A product manager at a health technology company works with an insurer on Monday, a hospital on Wednesday and a drug maker on Friday. She wants one set of tools for Claude that covers all three, and she worries that such a broad package would be costly to carry around.

Claude for Healthcare, in the GitHub repository anthropics/healthcare, is a single plugin for healthcare work. It bundles skills, which are procedures that Claude reads, for payer, provider, pharma and general engineering use. It also comes with hosted MCP (Model Context Protocol) servers already connected. The README answers the cost question directly: "Skills only load when relevant, so the bundle stays cheap." She installs the one `healthcare` plugin rather than choosing a separate package for each kind of client.